"Move the requests" is the final step in taking a customer's traffic off Enterprise Frontier Safeguards (EFS) on Claude Platform. The platform sends the customer's requests through the workspace without EFS and continues to include the customer's user profile ID on them. A customer who is moving to zero data retention (ZDR) gets a different destination, the workspace for ZDR traffic, except when the rules for stopping ZDR apply.